**Does a role with `capability_access_all_ga` get beta features too? Claude Enterprise.**

No. That action covers stable product features only, which means every feature not labeled beta or research preview. Its sibling, `capability_access_all`, is the one that covers every product feature. Both appear in a custom role's permission list as a single `organization` row, known as a blanket grant, when you call `GET /v1/organizations/rbac_roles/{rbac_role_id}/permissions`.

Apart from beta and research preview coverage, the two have the same gaps. Neither one includes model access, and neither includes the `permission_`-prefixed admin-panel permissions. `inference_hooks_inspection` is outside both as well: a role holds it only through a row that names it. So even a role with `capability_access_all` lacks `inference_hooks_inspection` unless its permission list has that explicit row.